**Questions a product lead asks about "promptable" offerings under EFS**

*We plan to offer Enterprise Frontier Safeguards (EFS) to our customers. What does "promptable" mean?*

EFS stores safety data for Claude traffic in a bucket that the platform or its customer holds, and offering it to customers is in beta on select models. An offering counts as promptable when end users can send open-ended prompts and get open-ended output. Anthropic provides a test for promptable and non-promptable offerings, and that test settles the answer.

*Why does the label matter?*

It affects which of your customers must be eligible for EFS.

*Anthropic approved us to offer EFS. Does that cover a promptable product?*

It may not. Some approved companies cannot offer EFS for a promptable offering, so approval alone leaves the question open.

*How do we find out, and when?*

If you are unsure, ask Anthropic before you begin the setup. Your account team is the contact, and a company without one goes to the Anthropic sales team.

*Suppose we are cleared, the product is promptable, and we keep the key and bucket. What follows?*

Every customer who gets EFS must be eligible, and you onboard them individually by getting each one's user profile approved. A user profile is an API record that lets Anthropic tell one customer's or application's requests apart from yours and from other customers'.

*Can those customers share a workspace?*

Yes. One workspace can carry requests from many customers, which is why each request includes a user profile ID. EFS applies to every request in a workspace that has it turned on.